Three things have changed since a legal operations specialist set up Anthropic's commercial-legal plugin from the claude-for-legal repository. Slack is now connected, the team wants positions for contracts where it is the buyer, and her manager may want to redo the whole setup later. She needs to know which command fits each case.

The plugin's cold-start-interview skill, which writes the team's practice profile, takes a flag for each:

```
/commercial-legal:cold-start-interview --check-integrations
/commercial-legal:cold-start-interview --side purchasing
/commercial-legal:cold-start-interview --redo
```

The first re-checks integration status and updates the Available integrations section without re-interviewing her. The second builds a playbook side that isn't configured yet, and `--side sales` does the same for deals where the company is the vendor. The third re-runs the interview and shows a diff before overwriting the existing profile.